Printing a time value returned for a Claude Managed Agents agent in PHP involves a formatting step, because the SDK (1.0.0 or later) supplies date-time objects for these fields. Calling `->format(DateTimeInterface::ATOM)` produces a string that is ready for a log line. This applies to the update time of an agent version, named `updatedAt`, and to the archive time of an agent, named `archivedAt`.

```php
// $version comes from agents->versions->list(), $archived from agents->archive()
echo "Updated: {$version->updatedAt->format(DateTimeInterface::ATOM)}\n";
echo "Archived: {$archived->archivedAt->format(DateTimeInterface::ATOM)}\n";
```